**Worked Example: From Zoom Webhook to Downloaded Transcript**

Suppose a server should collect a Zoom meeting's transcript as soon as it exists. The "AI Companion Integration" guide in the Zoom plugin of Anthropic's knowledge-work-plugins repository handles this with webhooks, which are event notifications that Zoom posts to the server.

Three events matter. On `meeting.ended`, the summary will be generated soon. On `recording.completed`, recording processing is complete and may include a summary. On `recording.transcript_completed`, the transcript is ready, and this is the case in which the example handler starts a fetch. The excerpt below keeps only that case:

```javascript
app.post('/webhook', (req, res) => {
  const { event, payload } = req.body;

  switch (event) {
    case 'recording.transcript_completed':
      fetchAndStoreTranscript(payload.object.uuid);
      break;
  }

  res.sendStatus(200);
});
```

The handler takes the meeting UUID from `payload.object.uuid` and answers with status 200.

Transcripts themselves live behind the Cloud Recording API, at `GET /v2/meetings/{meetingId}/recordings`. After parsing that response into `data`, the guide's example keeps only the relevant entries of `recording_files`:

```javascript
const transcriptFiles = data.recording_files.filter(
  file => file.file_type === 'TRANSCRIPT' ||
          file.file_type === 'CC' ||
          file.file_type === 'SUMMARY'
);
```

A `TRANSCRIPT` file is the full meeting transcript and comes as VTT or JSON. A `CC` file holds closed captions in VTT, and a `SUMMARY` file holds the AI-generated summary in JSON. Each kept file is then fetched from its `download_url`, again with the `Authorization: Bearer` header. The `file_extension` field decides how the body is read: `VTT` as text, `JSON` as JSON.